**Smallest valid request that enables Claude's bash tool in Python?**

Add one entry to `tools` with the two required fields, `type` and `name`. The `type` is the tool version, currently `bash_20250124`, and the `name` must be exactly `bash`. With the Anthropic Python SDK and `claude-opus-5-6`:

```python
import anthropic

client = anthropic.Anthropic()

response = client.messages.create(
    model="claude-opus-5-6",
    max_tokens=1024,
    tools=[{"type": "bash_20250124", "name": "bash"}],
    messages=[
        {"role": "user", "content": "Count the lines in every .md file here."}
    ],
)

print(response)
```

That request only declares the tool. The bash tool is a client tool, so when Claude answers with a `tool_use` block containing a command, your application has to run it and send back the output in a `tool_result` block.